The lua-lsp plugin for Claude Code documents a manual way to install the Lua language server. According to its README in Anthropic's anthropics/claude-plugins-official repository, a user can download pre-built binaries from the releases page at https://github.com/LuaLS/lua-language-server/releases. The README lists this manual option after its instructions for Homebrew on macOS and for package managers on Linux.